Analysts at a language-learning company need to open Claude transcripts and review files kept in the company's own S3 bucket. The quick fix on the table is read access to the entire bucket.

For an Enterprise Frontier Safeguards (EFS) bucket, access should be narrower, because the same KMS key also encrypts retained data. The grants go in the analysts' own IAM policies, and nothing the EFS Terraform file created has to change:

- `s3:GetObject` under `transcripts/`, `review-cases/`, `review-responses/`, `review-summaries/` and `review-notices/`
- `s3:ListBucket`, restricted to those folders with an `s3:prefix` condition
- `kms:Decrypt` on the bucket's key

Reading earlier versions of a file additionally takes `s3:GetObjectVersion` and `s3:ListBucketVersions`, limited in the same way. The analysts receive no S3 grant on any other folder.